A developer at a small scheduling company built an integration that lets people reach her company's service from Claude. She has two questions: how can she see whether it works well for the people who use it, and how can a second integration she is finishing get listed where Claude users look?

Anthropic addressed both on June 8, 2026, when it announced observability for developers building connectors. Connectors are built on the Model Context Protocol (MCP). With the announcement, developers can monitor their connectors' performance across Claude products, through a dashboard for connectors published in Claude's directory. They can also submit connectors to the directory in-app, directly in Claude. The dashboard launched in public beta. She opens it in Claude under Directory in Organization settings, provided she has Admin or Owner access on a Team or Enterprise plan.